**Q: Does Claude Code run my `apiKeyHelper` on every request? I'd like it to hit our vault less often.**

It doesn't run each time. An `apiKeyHelper` is the command that fetches your LLM gateway credential, and Claude Code keeps its output cached for five minutes by default. Once that lifetime has passed, the helper runs again.

You control the lifetime with `CLAUDE_CODE_API_KEY_HELPER_TTL_MS`, whose value is in milliseconds. For a 15-minute cache, use:

```bash
export CLAUDE_CODE_API_KEY_HELPER_TTL_MS=900000
```

Cache expiry isn't the only trigger. Claude Code also re-runs the helper in some other cases, so the number of calls can be higher than the lifetime alone suggests.